Anthropic's SDK, in Python or TypeScript, acts as the link between Claude and your browser or desktop when you use the beta browser or computer toolset. It has three jobs. It runs whatever checks you have configured. It forwards every call that passes those checks to your driver, the component you supply to operate the browser or desktop. It then takes the driver's return value and builds the `tool_result` from it.